Reviewing memberships one Friday, the IT lead of a language-learning app counts fourteen people in a Claude Enterprise group meant for whoever is fighting the current outage. No outage is open. Her automation lowers spending ceilings afterward but never takes anyone out of the group.

A temporary incident setup in Claude Enterprise can involve two changes: a raised cap through the Spend Limits API, and membership in a pre-provisioned incident-responders group whose custom role grants broader access. Both belong in one rollback, run when the incident system marks the incident closed. The membership is removed with:

```
DELETE /v1/organizations/rbac_groups/{rbac_group_id}/members/{user_id}
```

Fill in the group's ID, such as `rbac_group_01UvWxYzAbCdEfGhIjKlMn`, and the member's ID, such as `user_01AbCdEfGh`. In the same job, restore the spend limit recorded before the raise, or delete the override with `DELETE /v1/organizations/spend_limits/{spend_limit_id}` when the member originally had none.